**Why a Claude Enterprise member may lack a capability their role grants**

Suppose a custom role in a Claude Enterprise organization grants a capability, but the members assigned to that role still can't use it. One explanation is that the capability is switched off for the organization as a whole. The reverse case also blocks access: the organization has it on, but the role has it off. This two-switch requirement, organization setting plus role setting, applies to settings managed by role-based access control, abbreviated RBAC.